`/v1/organizations/external_keys` is the Admin API path for customer-managed encryption keys (CMEK), and both cloud platforms expose it. Claude Platform on AWS supports register, get, list, update and delete, and attaching a key to a workspace validates it. Claude Models on Google Cloud (Anthropic managed) supports create, get, list, update and delete. To verify and attach a key on Google Cloud, follow the CMEK setup for Google Cloud KMS.